While Anthropic considers his connector, the maker of an astronomy observing log wants to keep working, and he worries about undoing the request by accident. He has asked for sign-up from your connector so that stargazers who add the connector see a dialog box in Claude offering **Continue with Claude**.

The action to watch is a change to the OAuth app, meaning the app that his live server uses and not his test app. If a change starts a review of that app, the open connector review request is canceled, and its connectors go back to **Test link only** or **Not approved**. He would then have to request the connector review again once the app's review is over.

He holds his app edits until the request is settled. He also keeps in mind that Signing in with Claude is beta software that can change and might not suit production use.